At a `change_scan_effort` of `high`, the selection `all` takes in older flaws along with the others. The Claude Security plugin's GitHub Action scan therefore passes explicit ids such as `F1,F3`, those of findings lacking `older_than_the_change`, and uses `all` in other cases. Patch drafting needs at least one surviving finding without that field, bases patches on the scan's stamped commit, `revision.commit`, and proceeds even when the working tree is unclean. This is how the ci-review skill for Claude Code runs the suggest-patches recipe.